A backend engineer generating a lookup table of operation names finds that some of his guessed names don't match. The outbound calling operation IDs of the Zoom Phone API, as listed in the Zoom plugin in Anthropic's knowledge-work-plugins repository, follow one pattern with uneven capitalization. Each ID inserts a level name, which is `Account`, `Site`, `User` or `CommonArea`:

```
Get{Level}OutboundCallingCountriesAndRegions
Update{Level}OutboundCallingCountriesOrRegions
list{Level}OutboundCallingExceptionRule
Add{Level}OutboundCallingExceptionRule
delete{Level}OutboundCallingExceptionRule
Update{Level}OutboundCallingExceptionRule
```

The `list` and `delete` IDs start in lowercase, while `Get`, `Add` and `Update` are capitalized, giving `listSiteOutboundCallingExceptionRule` alongside `AddSiteOutboundCallingExceptionRule`. The Get ID also says `CountriesAndRegions`, whereas the Update ID says `CountriesOrRegions`. Six templates across four levels produce all 24 Outbound Calling IDs, such as `deleteCommonAreaOutboundCallingExceptionRule`.